**Comparing the methods of `ActionContext` in the Email Agent Demo**

In Anthropic's Email Agent Demo, an action is a one-click email operation whose handler function receives a `context` object of type `ActionContext`. Many of its methods can be sorted by what they reach.

| Purpose | Called as | Methods |
|---|---|---|
| Reading email | `context.emailAPI.` | `getInbox`, `searchEmails`, `searchWithGmailQuery`, `getEmailsByIds`, `getEmailById` |
| Changing email | `context.` | `archiveEmail`, `starEmail`, `unstarEmail`, `markAsRead`, `markAsUnread`, `addLabel`, `removeLabel` |
| Sending email | `context.` | `sendEmail` |
| AI processing | `context.` | `callAgent<ResultType>()` |
| External APIs | `context.` | `fetch` |
| Server logs | `context.` | `log` |

The read methods sit under `emailAPI`, while the operations that alter or send mail are called directly on `context`. Among the readers, `getInbox` accepts options such as `limit` and `includeRead`, and `searchWithGmailQuery` accepts a Gmail query string:

```typescript
const emails = await context.emailAPI.getInbox({ limit: 30, includeRead: false });
const results = await context.emailAPI.searchWithGmailQuery("from:sender after:2024/01/01");
await context.addLabel(emailId, "label-name");
```

Two methods take an options object with both core and optional fields. For `sendEmail`, the core fields are `to`, `subject` and `body`, with `cc`, `bcc` and `replyTo` as extras. For `callAgent`, the core field is `prompt`, and the caller may add `systemPrompt`, `maxTokens` and `tools`, for example `["Read", "WebSearch"]`.

The last two rows deal with systems outside the mailbox. `context.fetch` takes the URL of an external API, as in `context.fetch("https://api.example.com/data")`. `context.log(message, level)` writes an entry that is visible in the server logs, with "info", "warn" or "error" as the level.